**Q: Where in a manual Python agent loop does the pause handling belong, and how do I keep it from spinning forever?**

Put it directly after each Claude API request, ahead of any other `stop_reason` check. `pause_turn` signals that the server-side tool loop (code execution, web search) reached its iteration limit. A bounded `for` loop caps the resumes, and a final check raises if the turn never finished:

```python
for _ in range(5):  # at most five resumes
    if response.stop_reason != "pause_turn":
        break
    messages.append({"role": "assistant", "content": response.content})
    # once a response has a container, also pass container=<last container.id>
    response = client.messages.create(
        model="claude-opus-5-6", max_tokens=16000, messages=messages, tools=tools
    )
if response.stop_reason == "pause_turn":
    raise RuntimeError("giving up: turn still paused after 5 resumes")
```

The `container` argument matters because a resumed turn without it runs in a new container and loses files written before the pause.